**If the safety data in our bucket is "sealed," how would anyone on my team review a case?**

Only part of the data is sealed. Under Enterprise Frontier Safeguards (EFS, in beta), Transcripts and Safety Cases aren't sealed, so your team can read them. That matters because EFS always has Anthropic Human Review off, which makes reviewing Safety Cases your own team's job.

Two settings decide where things go. **Sealed Safety Data storage** in the Claude Console (`safeguards_storage` in the Admin API) picks the bucket for sealed data. **Safety Case and Transcript storage** (`transcripts_storage`) picks the bucket for the readable Transcripts and Safety Cases. Both can name the same Google Cloud Storage bucket. Your reviewers need access to those files, and you grant it yourself in Google Cloud IAM.